**Q: If everything I send to a Claude Managed Agents (beta) session is handled in order, how could a stop request ever arrive in time?**

`user.interrupt` is exempt from that ordering. Ordinary user events wait their turn in the server-side queue, but an interrupt jumps ahead of any pending user messages and forces the session into `idle`. A stop request therefore doesn't sit behind the messages that were sent before it.

A budget pause is the exception. While the session is paused at its budget (`stop_reason: budget_reached`), the interrupt is accepted and ignored: it is never persisted and changes nothing.